New hires at a fintech company keep asking Sam which of the gateway's models to choose, because every gateway row in Claude Code's `/model` picker says only "From gateway". Sam has been answering in chat one person at a time.

The picker can carry that guidance. Entries added by gateway model discovery, Claude Code's opt-in lookup of `/v1/models` on an Anthropic Messages gateway, display the model's `description`, collapsed to a single line. "From gateway" is the fallback text for an entry that has none. Sam adds the field to each entry in the `data` array:

```json
{
  "id": "claude-sonnet-4-6",
  "display_name": "Claude Sonnet 4.6",
  "description": "Default model for everyday coding tasks"
}
```

Version matters too. Before Claude Code v2.1.257, all discovered entries read "From gateway", so anyone on an older release must update to see the descriptions.